**I've been putting the signature check at the very top of my Zoom Team Chat webhook route, ahead of any event logic. Is that where it belongs?**

Yes. The Team Chat webhook guide in the partner-built Zoom plugin for Claude says to always verify signatures, and its recommended route calls the check before handling any event. It marks a route with no verification as bad because it is vulnerable to fake webhooks.

```javascript
app.post('/webhook', (req, res) => {
  verifyZoomWebhookSignature(req);
  // ... handle event
});
```

`verifyZoomWebhookSignature` is the guide's own helper function. It calculates an HMAC-SHA256 over `v0:{timestamp}:{JSON body}` with the secret token, compares the result with the `x-zm-signature` header, and throws an error when they don't match.